**Briefing: Intuit's Reported Results with Claude in TurboTax**

**The company.** Intuit is the global financial technology platform for consumers and small businesses. Anthropic's customer case study classifies it as a large company in the financial services industry, gives its location as North America, and lists the product it uses as the Claude Platform.

**The deployment.** Intuit integrated Claude into its AI financial assistant in order to generate clear and accurate tax explanations for millions of TurboTax customers. The case study says that this drove more customers to successfully file their taxes in 2024 and boosted helpfulness ratings.

**Helpfulness.** Once Claude powered the federal tax explanations, Intuit saw customer ratings on helpfulness rise. The baseline for that comparison is Intuit's previous experiences that weren't powered by Claude.

**Conversion.** Intuit also observed a higher conversion rate for successful federal tax filings. Anthropic's case study calls this outcome "a win-win for customers and Intuit."

**Scale.** According to the case study, Claude scaled to serve millions of customers during peak tax season. That capacity was a necessity, because the days on which people file their taxes are concentrated. The case study adds that Intuit could depend on Claude's safety, security and reliability to deliver optimal performance to its end customers.

**Limits of the figures.** The helpfulness and conversion results are reported as increases with no percentages attached, and the case study does not identify which Claude model version Intuit used.